A subtitling studio wants Claude to load caption files into a desktop video editor and check the timing on screen. The lead has narrowed the choice to Claude Fable 5.2 or Claude Opus 5.6 and hopes that whichever she picks will run on the studio's Microsoft Foundry (hosted on Azure) account.

Driving a desktop is the job of the computer use tool, which gives Claude screenshots and mouse and keyboard control. For this tool, both candidates have the same footprint. Fable 5.2 and Opus 5.6 are available on the Claude API, Claude Models on Google Cloud (Anthropic managed and Google managed), Microsoft Foundry (hosted on Anthropic), Amazon Bedrock (bedrock-runtime) and Claude Platform on AWS. Microsoft Foundry (hosted on Azure) lists neither, and Amazon Bedrock lists neither. She can move to one of the six supported platforms or choose a model that Azure hosting lists, such as Claude Opus 5.5.